**Workspace membership activity types in the Compliance API**

`platform_workspace_member_added`, `platform_workspace_member_removed` and `platform_workspace_member_updated` are values that the `activity_types[]` filter accepts on the Claude Compliance API endpoint `GET /v1/compliance/activities`. They mark a member joining a workspace, being taken out of it, or being updated. Two more values cover read access: `platform_workspace_member_viewed` means that one workspace member was viewed, and `platform_workspace_members_listed` means that the workspace's members were listed. The filter cannot be combined with `exclude_activity_types[]`.

```
GET /v1/compliance/activities?activity_types[]=platform_workspace_member_added
```